Covered Models are Claude models that require 30-day data retention, and they include Claude Opus 5.6 and Claude Fable 5.2. When an iOS or macOS app using App Attest (on-device authentication for the Claude API) calls one, Anthropic retains the response and the request, including any earlier messages in that request. The developer should declare this retention in two places: the App Store privacy details and the app's privacy policy.